A good first command after setup asks nothing of the user and gives an immediate overview of where the matter portfolio stands. For those two reasons, the closing offer in the `cold-start-interview` skill of the litigation-legal plugin, part of Anthropic's anthropics/claude-for-legal repository, recommends starting with this zero-input portfolio rollup once the practice profile has been written:

```
/portfolio-status
```